A README that points readers to detailed documentation for both Claude Opus 5 and Claude Sonnet 5 needs two links, since each model has its own document. For Claude Opus 5, use https://www.anthropic.com/claude-opus-5-system-card. For Claude Sonnet 5, use https://www.anthropic.com/claude-sonnet-5-system-card. Anthropic titles these documents the Claude Opus 5 System Card and the Claude Sonnet 5 System Card.